When an organization wants to reach its Claude usage data programmatically, the access goes to its Primary Owners. They can get at activity events, chats, files and projects through code, and they are also the ones who switch the capability on for the organization. Anthropic provides this access through the Claude Compliance API, which it presents to Enterprise plan admins and to security, compliance and governance teams.